Getting rid of a hookify rule for good means deleting the rule's `.local.md` file, while the plugin's configure command enables or disables rules. Changing a rule by hand is also possible: open its file, named in the form `.claude/hookify.*.local.md`, and edit it directly. For a view of every rule that is configured, Anthropic's hookify plugin provides `/hookify:list`.